# Revising a quote in Claude for Manufacturing

Claude for Manufacturing is a plugin published in Anthropic's `claude-plugins-official` repository, with skills for plant work such as quoting make-to-order jobs. Its `quote-build` skill includes a reference file, `revisions.md`, on what it calls the negotiation loop: the rounds of revision that follow a first quote. The file holds that most of an estimator's time goes into revisions, not first drafts, and for that reason the skill treats revising as core behaviour rather than a follow-up feature.

The starting rule is that a counter is not a new quote. A counter is the customer's reply to a quote, such as "can you do better at 1,000?", "we need it two weeks earlier" or "drop the anodize". The skill tells Claude to revise the existing quote in place and preserve a change record.

According to `revisions.md`, the alternative has a predictable result. A plant that treats each counter as a fresh quote ends up with four versions in circulation, no record of what was conceded, and two people quoting the same job to the same customer at different prices. The file says this happens constantly and is "entirely a bookkeeping failure."

The change record holds five things for each revision:

1. The revision number and date, running sequentially on one quote instead of under a new reference.
2. What the customer asked for, in the customer's own words.
3. What changed in the quote, line by line, from old value to new value.
4. Why it changed, meaning the reason and not just the delta.
5. What was asked about but did not change, which covers the concessions that were declined.